`/debug-zoom` is the slash workflow in the Zoom plugin for Claude that triages a broken Zoom integration and isolates the failing layer. It is implemented as a skill at `skills/debug-zoom/SKILL.md`. The user describes the symptom after the command. The plugin's README shows it with a webhook problem that appears in only one environment:

```text
/debug-zoom My Zoom webhook signature verification fails in production but not locally
```